During a design review, a backend developer objects: "We already have a ratified way for apps to sign themselves up on the fly. Why would the Model Context Protocol add an unratified one?" His own authorization server, meanwhile, has a client table that grows without limit.

The ratified method is OAuth Dynamic Client Registration (DCR, RFC 7591), in which a client sends its metadata to a registration endpoint. SEP-991, the MCP proposal created 2025-07-07, argues that ratification has not spared DCR from implementation challenges in an open ecosystem like MCP. Servers must manage unbounded databases, handle expiration and trust self-asserted metadata.

Those difficulties motivated Client ID Metadata Documents, where the client's ID is an HTTPS URL that the server fetches to read the metadata. That specification was still a draft when SEP-991 was written, a risk the proposal accepts after weighing it against DCR's known problems.